**Q: Swapping the advisor's model to Claude Fable 5.2 is just config, so I can flip it on conversations already in progress, can't I?**

Make that change in new conversations. The advisor tool (beta) is defined inside `tools`, so changing its `model` to `claude-fable-5-2` or `claude-mythos-5-2` counts as an edit to `tools`. Claude Fable 5.2 runs a prefix check on each request, which catches mid-conversation changes to `system`, `tools`, or earlier messages.

A request that sends earlier thinking blocks back after the advisor change fails that check and returns a 400 error. The exception is when `thinking.block_binding.prefix_mismatch_behavior` is `"drop_block"`, which requires the `thinking-binding-controls-2026-08-01` beta header and continues without the affected reasoning.